# Choosing a key for the Compliance API

Four kinds of key exist across claude.ai and the Claude Console, and only two of them work with the Compliance API. Which of the two you create depends on the Claude product your organization uses.

**A Claude Enterprise tenant needs content or organization data.** Use a Compliance Access Key, which starts with `sk-ant-api01-...`. Primary owners and organization owners create it in claude.ai on the API settings page (**API** under **Organization settings**, `claude.ai/admin-settings/api-access`). It serves the Activity Feed, chats, files, projects, users, organization metadata, organization settings, and sessions in apps such as Cowork and Claude Code. Every Compliance API endpoint accepts it except parts of the Safety Cases API.

**An organization admin works in the Claude Console.** Use a Console Admin API key, which starts with `sk-ant-admin01-...` and comes from the Admin keys page at `platform.claude.com/keys/admin-keys`. This is the key for the Admin API. Its reach inside the Compliance API is narrower: the Activity Feed and Safety Cases. To use it for Safety Cases, create it while the Safety Cases API is available.

**You already hold another key.** An Analytics API key is made on the same claude.ai API settings page, but it belongs to the Claude Enterprise Analytics API and has no Compliance API access. A Claude API key (`sk-ant-api03-...`) from the Claude Console API keys page calls Claude models and has none either.

**The task is reading a flagged message.** No key applies here. That operation takes an access token.